**Briefing: what a marketing team should know about the PaidSync plugin for Claude**

*What it is.* PaidSync is a plugin listed in the Claude marketplace. It gives Claude a connection to ad accounts that belong to the user.

*Who makes it.* The maker is PaidSync. The listing shows the developer tier Verified, a label for plugins whose developers have had their identity verified by Anthropic.

*Where it is filed.* The plugin appears under Marketing, APIs and Finances.

*How it connects.* A connector is the component that links Claude to the accounts, and this plugin comes with one. The PaidSync connector connects to mcp.paidsync.ai, and Claude reaches the user's ad and analytics accounts through it.

*What it reaches.* Google Ads, Meta, LinkedIn, TikTok and Microsoft Advertising accounts are covered, along with other ad accounts. Beyond the ad platforms, the plugin connects to GA4, Tag Manager, Search Console and Merchant Center.

*Where to begin.* Skills are the parts of the plugin meant for particular requests, and one of them shares the plugin's name. The `paidsync` skill is the entry point for any question about the user's own paid ads or ad accounts. The platforms it names include Google Ads, Meta (meaning Facebook and Instagram), LinkedIn, TikTok and Microsoft Advertising, as well as Snapchat, Reddit, Pinterest and X.

*Who approves changes.* The user does. Claude is instructed to wait for the user's yes before changing an account.